**I'm writing a small parser for the research output of asset-comps. Am I right that the main drug's efficacy and safety data are structured the same way as the competitors'?**

That's right. In `findings.json`, which the asset-comps skill in anthropics/life-sciences writes and updates during its research phase (Phase 2), the `subject_asset`, meaning the drug being analysed, has efficacy entries in the same shape as a competitor's efficacy and a safety object in the same shape as a competitor's safety. Your parser should expect six top-level keys: `researched_on`, `subject_asset`, `landscape`, `competitors`, `coverage` and `anomaly_flags`. Note that `researched_on` is not always a single date. It is a YYYY-MM-DD value, or the first and last day if enumeration and research took several days.